An engineering manager browsing GitHub finds a page about failed card payments, complete with incident numbers and team handles, and wonders whether it records a real company's outages. It does not. The file is `examples/run1-webshop/references-card-declines.md` in Anthropic's repository `anthropics/oncall-kit`, and its header marks it "FICTIONAL — example artifact." It is a triage reference, meaning a guide to diagnosing one class of incident, written for card declines at a made-up web shop. It shows what Phase 1 (Mine) of `oncall-setup` drafts from past incidents; in the fiction it came from 14 incidents between 2026-04 and 2026-06. IDs such as INC-311, teams such as `@payments-core` and `@risk-eng`, and the counts and time windows are all sample data. The manager can study it as an example of the kit's output but should not cite its figures as real.